The first question after every release of a tax-form walkthrough app is slow, even though a priming call runs successfully at deploy and its usage shows a cache write. The developer stripped that call down to the system prompt alone, reasoning that a request with no answer needs no reasoning settings.

On the Claude API, thinking and effort settings are rendered into the prompt. Prompt caching is a prefix match on the exact rendered bytes, so these settings take part in matching. A `max_tokens: 0` pre-warm that uses different values from production can write a cache entry that production requests never read, while still paying the cache-write charge.

If the app's real traffic uses adaptive thinking, for example `thinking={"type": "adaptive"}` with `output_config={"effort": "high"}` in the Python SDK, the pre-warm should send those same values. Extended thinking (`thinking.type: "enabled"`) cannot be copied, because `max_tokens: 0` rejects it.